A contractor's clever refactor of a payroll-software module happened in Claude Code on a laptop, and the platform team wants to see how it was done. Asking people to export terminal history by hand has not worked. The company is on Claude Enterprise.

On August 11, 2026, the Compliance API added transcripts of Cowork and Claude Code sessions that run on users' machines, in beta for Claude Enterprise organizations:

```
GET /v1/compliance/apps/sessions/local
GET /v1/compliance/apps/sessions/local/{session_id}
GET /v1/compliance/apps/sessions/local/{session_id}/messages
```

In order, they list sessions across the organization, retrieve one session's metadata, and return its transcript. All three used the existing Compliance Access Key with the `read:compliance_user_data` scope. The team lists sessions, checks metadata to find the right one, then reads its messages. The endpoints left beta for Cowork and Claude Code sessions on August 26, 2026.